**Plan: go live with Continue with Claude, watch a small tester group, then widen. Any catch?**

**Answer:** The tester-only stage isn't available after launch. Once Anthropic turns on the **Continue with Claude** dialog box for your connector (sign-up from your connector, part of the Signing in with Claude beta), you can't limit it to testers.

Do the small-group stage beforehand on your connector's test page on claude.ai. That page brings up the dialog box each time someone clicks **Connect** or **Test again**, so your testers can repeat the flow as often as needed. Running tests there doesn't start a review; Anthropic's review is something you request separately.